**Does self-hosted Claude Managed Agents 0.17 support workload authorization grants?**

It doesn't. Release 0.17 and every earlier release lack workload authorization grants (WAG), the beta feature in which the server signs a short-lived JWT for an agent and trades it for an OAuth access token. The gap affects startup too: a 0.17 or earlier release can't start if `agent_identity.wag` is set. When you roll back an upgrade to one of those releases, make sure that `agent_identity.wag` is not set before you start the server. Leave the `wag` credentials whose records you saved, and their vaults, in place all the same.